**Picture in one turn, question in the next? Or how do I pair them up?**

*My instinct from chat apps is to post the image first and then type a follow-up message.*

One message is enough in the Claude Messages API. Anthropic's vision example uses a single message with `"role": "user"` and makes its `content` an array of two blocks, the image first and the text second:

```json
{
  "role": "user",
  "content": [
    {
      "type": "image",
      "source": {
        "type": "url",
        "url": "https://platform.claude.com/docs/images/vision-example.jpg"
      }
    },
    {"type": "text", "text": "What is in the above image?"}
  ]
}
```

The wording "above image" matches that order, since the image block comes before the question. The example's `base64` request is laid out identically, with only the `source` object changed.